PHP 8 property types drive the JSON Schema that the Claude PHP SDK produces for structured outputs. The mapping is `string` to `"string"`, `int` to `"integer"`, `float` to `"number"`, `bool` to `"boolean"` and `array` to `"array"`. A property typed as a class that implements `StructuredOutputModel` becomes a nested object.

```php
use Anthropic\Lib\Concerns\StructuredOutputModelTrait;
use Anthropic\Lib\Contracts\StructuredOutputModel;

class Product implements StructuredOutputModel
{
    use StructuredOutputModelTrait;

    public string $name;
    public int $stock;
    public float $weight;
    public bool $available;
}
```

These four properties become a string, an integer, a number and a boolean.